If `RegisterAccountExternalStorage` or `UpdateComplianceSettings` is absent from the action reference you are reading, that does not make it optional. Both are among ten `aws-external-anthropic` storage, program, workspace-policy and compliance actions that a custom policy has to allow for Enterprise Frontier Safeguards setup, in beta on Claude Platform on AWS. Adding cloud resources and turning the feature on also takes `RegisterKey`, `ListKeys`, `GetKey`, `CreateWorkspace`, `ListWorkspaces`, `GetWorkspace`, `UpdateWorkspace` and `AssumeConsole`. Those eight do appear in that reference, "IAM actions for Claude Platform on AWS".